After new generated code lands in Anthropic's Python SDK, a release engineer sees a streaming test go red, although nobody touched the streaming helpers. She asks whether the test is flaky.

It is doing its job. Most of the SDK is generated from the OpenAPI spec, and the `CLAUDE.md` guide in anthropics/anthropic-sdk-python names two tests that watch for drift: `test_message_delta_fields_are_all_accumulated` and the `TRACKS_TOOL_INPUT` exhaustiveness test. Both are tripwires, meaning they fail when codegen adds something that the streaming accumulator misses. The accumulator is the code that builds a message snapshot from stream events.

Her fix is to make the accumulator handle the addition. The guide asks contributors to keep both the beta and the stable versions passing. It also counts hand-listing fields with no tripwire as a common mistake, so any new hand-written list needs a tripwire of its own.